**Q: I assume that once the plotting script finishes, Claude just hands me the sweep charts as they came out. Is that how the eval-audit-and-sweep skill works?**

No, a review step comes first. The eval-audit-and-sweep skill, from Anthropic's "Picking the Right Model" Code with Claude workshop, tells Claude to read the generated PNGs back and sanity-check them as a first-time viewer would. These are the three plots of pass rate against output tokens, agent cost and time to last token. Claude asks two questions of them. Is anything on the canvas not explained by a legend? Does any legend text state something already obvious from the entries? Whatever turns up is to be fixed before the plots are shown to the user.